**Can one short-term Bedrock token be shared across AWS regions?**

*I generated a short-term token an hour ago and want to point my Claude calls at a second region with it.*

That won't work. A short-term Amazon Bedrock bearer token (AWS calls it an API key) is valid only in the AWS region where you generated it, so generate another in the second region. Two more limits apply when you use one with Claude in Amazon Bedrock. It expires after at most 12 hours, or sooner if the AWS session that generated it ends first. It also carries the permissions of the IAM identity that generated it.